Conference organizers use a venue-sourcing product whose chat screen calls Claude Opus 5.5 through the Messages API. The developer is adding an agent on Managed Agents, where some steps are trivial and others weigh many trade-offs. He is looking for the switch that enables reasoning, and he hasn't chosen a cloud.

No switch is needed. Adaptive thinking, in which Claude determines for each request whether to think and for how long, is always on in Managed Agents.

It is available with Managed Agents on three platforms: the Claude API, Claude Platform on AWS, and Claude Models on Google Cloud (Anthropic managed). On each one, the models listed for Managed Agents are the same as those listed for the Messages API. Claude Opus 5.5 appears on all three. The lists do differ between platforms: Claude Platform on AWS has no Claude Mythos model.